A dashboard filtered on `claude-code-desktop` could stop matching Claude Desktop's Code sessions after the update to version 6.28899.2, released 2026-11-19, while Cowork and Chat continued to appear as `cowork`. The cause was that Code sessions started using an administrator-supplied name instead of the old one. That name is the `service.name` value set in the managed configuration key `otlpResourceAttributes`.